# Decision guide: when restarting Claude Desktop is the fix under the HIPAA configuration

The HIPAA configuration is a Claude Enterprise organization setting that covers Cowork (local mode), meaning Cowork run in Claude Desktop on a member's macOS or Windows computer. Several problems on managed computers involve a restart, but its role differs by symptom.

**A restart is the whole fix** when restrictions remain after a member switches organizations. Once Claude Desktop has run under the HIPAA configuration, it holds on to some restrictions until it restarts, no matter which organization the member selects.

**A restart is the first step** when the **HIPAA configured** label is missing. Restart, then open the account menu, because members who have unified Claude see the label only there. If it still doesn't appear, check two causes in order. First, use the account menu to confirm that the member is signed in with their work account and, if several organizations are listed, that the Claude Enterprise organization is selected. Second, ask the Primary Owner to check **Organization settings > Data and privacy**, since the configuration may not be applied yet.

**A restart is the last step** for "Sign-in is blocked by this device’s configuration". This message means Claude Desktop can't read the `forceLoginOrgUUID` value in the Claude Desktop policy. Correct the value and deploy the policy again before restarting.

**An update is needed** for "Update required". The computer's Claude Desktop version is below the minimum required for the HIPAA configuration, so install a newer version.